**One version header per session, or every call?**

*My bash script makes about ten curl calls to Anthropic's Admin API. I put `anthropic-version` on the first one and figured it would stick.*

It has to go on all ten. With curl, every request to the Admin API under `https://api.anthropic.com/v1/organizations/*` needs its own `anthropic-version` header alongside the credential, and `2026-10-21` is an example value:

```bash
curl https://api.anthropic.com/v1/organizations/workspaces \
  -H "x-api-key: $ANTHROPIC_API_KEY" \
  -H "anthropic-version: 2026-10-21"
```

The key here is an Admin API key (`sk-ant-admin...`). If you pick `2026-10-21`, note that several responses on that version omit older fields without an error; API key objects, for instance, carry `scope` in place of `workspace_id`.